Meera is writing a Linux bot that saves the sound from online language lessons. To write a playable audio file, she has to know how the samples are encoded, how fast they were sampled and whether they are mono or stereo.

The Zoom Video SDK Linux API reference, part of the Zoom plugin in Anthropic's `knowledge-work-plugins` GitHub repository, describes `AudioRawData` as the raw audio interface. Each object carries both the samples and the details Meera needs:

```cpp
class AudioRawData {
public:
    virtual char* GetBuffer() = 0;           // PCM 16-bit buffer
    virtual unsigned int GetBufferLen() = 0; // Buffer length in bytes
    virtual unsigned int GetSampleRate() = 0;// Sample rate (Hz)
    virtual unsigned int GetChannelNum() = 0;// Channels (1=mono, 2=stereo)
    virtual unsigned long long GetTimeStamp() = 0;
};
```

`GetBuffer()` returns 16-bit PCM audio, and `GetBufferLen()` gives its length in bytes. She reads the rate in Hz from `GetSampleRate()` and checks `GetChannelNum()`, where 1 means mono and 2 means stereo. `GetTimeStamp()` returns an `unsigned long long` timestamp.